**Q: If my supplier has a minimum order quantity, each product line has to reach it, doesn't it? I'm wondering how the inventory planner in Anthropic's small-business plugin treats that.**

Usually it doesn't work that way. According to the velocity-and-reorder reference of the plugin's inventory-planner skill, a minimum order quantity (MOQ) is almost always a floor on the whole vendor order, not on each line. Vendors set a minimum dollar or unit amount per shipment.

So the skill has Claude check the order total against the minimum first. Three items that each fall short on their own may clear it together. The reference also warns that splitting one line to hit a shipment minimum orders stock nobody needs.